**Decision guide: when to ask Claude through the BambooHR connection**

The BambooHR listing in the Claude marketplace names four situations in which it says the connection is useful. This guide matches each one to what Claude can do once BambooHR is connected.

**If numbers are needed before a meeting,** such as headcount or turnover, the choice turns on whether a suitable report already exists. A report saved in BambooHR can be run by Claude. When no saved report fits, Claude can build an ad hoc (one-off) query against the company's employee data.

**If the question concerns a candidate,** the listing describes checking that person's status without opening the ATS (applicant tracking system). Claude can review applicants and their place in the hiring pipeline. The hiring tools, the operations listed for Claude in this area, include `get-applications`, `get-application-details`, `create-application-comment` and `get-job-summaries`.

**If time off requests have accumulated,** clearing that backlog is another use the listing names. Its time off tools include `create-time-off-request`.

**If a people question comes up during unrelated work,** the listing says the connection is useful for answering it in the middle of that other task.

One more area falls outside those four situations but within the connection's reach. When a goal or milestone needs to be set up or changed in BambooHR, Claude can create it or update it.